**Isn't Claude's reasoning only available once the entire response has finished? My users stare at a spinner on hard questions.**

It's available sooner. With thinking on the Claude API, where Claude reasons through a problem before answering, an application can stream thinking summaries. Your interface shows a summary of Claude's thinking as it arrives, and then it shows the answer.

Producing that summary has no charge, though the full thinking is billed as output tokens. The part that does wait for the end of the stream is the token breakdown: `output_tokens_details` arrives only in the final `message_delta` event. The usage data has this shape:

```json
{
  "usage": {
    "input_tokens": 64,
    "output_tokens": 505,
    "output_tokens_details": {
      "thinking_tokens": 163
    }
  }
}
```

Here, 163 of the 505 billed output tokens were thinking.